A ticket router may need only the intent label from Claude's reply, separate from the summary. Because the classification prompt asks for each part in its own XML tags, Anthropic's Python example captures the text between the tags, trims it, and uses `""` when the tags are not found. Python's `re.search` does the work on `summary_and_intent`, the response text:

```python
import re

intent_match = re.search(r"<intent>(.*?)</intent>", summary_and_intent, re.DOTALL)
intent = intent_match.group(1).strip() if intent_match else ""
```

Swapping in `r"<summary>(.*?)</summary>"` extracts the summary the same way.